An extension built for one domain, a product or business concern specific to one implementation, and an SDK API or implementation detail with no connection to transports have something in common in Model Context Protocol (MCP) governance. Each appears on the out-of-scope list of the group responsible for transport bindings and transport-adjacent protocol architecture. That group is the MCP Transports Working Group.